Controlling when Claude calls a developer's tools is one concern in building with tool use on Claude Platform. Two others sit beside it: each tool needs its schema specified, and each needs a description written well enough to be effective. A developer adding a calculator tool to an application deals with all three. Claude Platform groups the schema, the description and the control over calls under the heading of defining tools.